**Retry without tool search behind an LLM gateway**

The retry without tool search is a fallback in Claude Code v2.1.305 or later for requests sent through an LLM gateway. Tool search normally defers MCP tool definitions until they're needed. After a `400` or `422` response, Claude Code can resend the request without it. A successful retry shows nothing on screen and needs no action from you; MCP tools load upfront instead. Claude Code attempts tool search again later, which costs another rejected request.